**Bring a driver, configure checks, hand off the loop**

A TypeScript or Python team that wants Claude to operate a browser can limit its own work to two things: supplying a driver and choosing which checks to configure. The driver may come from a partner or be written in-house. Running the loop and those checks is left to the SDK. This arrangement comes from the SDK toolsets for browser and computer use, whose browser toolset class is currently in beta.